Because its agents were only as good as the data beneath them, Cox Communications rebuilt that data layer in six layers. At the bottom, the company's existing classic machine learning is referenced and extended with new signals and feature stores. Higher up, Claude models are injected behind the scenes to produce insights Cox couldn't get before, according to Head of AI Eric Pace. Cox calls this AI-curated architecture The Cube, as Anthropic reported on June 29, 2026.